An engineer who builds lesson plans for a tutoring company notices that a ten-lesson unit from Claude stops halfway through a sentence in lesson eight. No error was raised, so he suspects that his database is clipping the text. His logs show that the Claude API response carried a `stop_reason` of `max_tokens`.

That value explains the symptom. Every request in his Python code sets `max_tokens`, a cap on the length of the reply. A `stop_reason` of `max_tokens` means that Claude stopped sampling because it reached the cap, so the text can break off partway through the requested output. With the Anthropic Python SDK, where `message` is the object returned by `client.messages.create(...)`, he can flag these cases:

```python
if message.stop_reason == "max_tokens":
    print("Reply was cut off at the max_tokens limit")
```

The database is fine; the reply was incomplete when it arrived.